An untested rule that denies too much would interrupt members if enforced right away. Claude Enterprise Inference hooks let an organization see those denies on real traffic first: its AI security server returns verdicts, but neither a deny nor a server outage keeps a request from the model. Tool calls are reported when **Validate tool calls** is on, and none is blocked. Uploads are the partial exception, since a few are refused under the beta **Check files** switch, as when the organization's settings can't be read by Anthropic. This way of running before enforcement is shadow mode.